How long does a coding agent's longest turn get? The maintainer of a warehouse-robot fleet manager needs that tail to set the output cap, the token limit on each turn.

Anthropic recorded turn lengths on internal repository tasks with the cap at 128,000. Turns above 16,384 tokens were rare: 0.46% for Claude Fable 5.1, 0.56% for Claude Opus 5.5 and 1.7% (303 of 17,750) for Claude Fable 5.2. The longest Claude Opus 5.5 turn was about 61,000 tokens. One Claude Fable 5.1 turn reached 128,000, and 2 of its 14,331 turns exceeded 64,000. Claude Fable 5.2 had 7 turns over 64,000; its counts include attempts that were canceled and run again. A 64,000-token cap would have fit every Claude Opus 5.5 turn in those runs and all but a few turns of the two Fable models.